**Q: I want my Windows app to show users what their Zoom cloud recording is doing. Which states does the SDK report that I could display?**

The Windows cloud recording example in the Zoom plugin, from Anthropic's knowledge-work-plugins repository, handles five values of the Zoom Video SDK's `RecordingStatus` type:

- `RecordingStatus_Start`: recording has started.
- `RecordingStatus_Stop`: recording has stopped.
- `RecordingStatus_Pause`: recording is paused.
- `RecordingStatus_Connecting`: the SDK is connecting to the recording service.
- `RecordingStatus_DiskFull`: recording stopped because the disk is full.

The status reaches your app through the `onCloudRecordingStatus()` callback. The example handles these five in a `switch` statement, and its `default` branch prints any other status value.